**Who chooses the kept turns**

The kept turns in keep-tail compaction (a Claude API beta, header `compact-2026-09-04`, that summarizes older turns and preserves recent ones) are chosen entirely in application code. No request parameter selects them. The developer picks a position in the message history, called the cut point. Messages before that position go into the compaction request and come back as a summary. Messages from that position to the end are held back and later resent as they were.